**Q: I'm new to all this. I've got the CodeRabbit plugin set up in Claude Code, so how do I actually get it to look at what I changed? Is there a command I have to memorize?**

There is a command, but plain language works too. To have the CodeRabbit plugin review your code changes in Claude Code, run:

```
/coderabbit:review
```

You can also ask naturally, with requests such as "Review my code", "Check for security issues" or "What's wrong with my changes?" Either route depends on one prerequisite: the CodeRabbit CLI must be installed and authenticated before you use the plugin.